Exporting `ANTHROPIC_BASE_URL` is the final step of terminal login to a self-hosted Claude Managed Agents server. The developer keeps one terminal for the server and sets the variable there to the URL that `cma-server-admin login` used, so that the `ant` CLI targets it:

```bash
export ANTHROPIC_BASE_URL=https://cma.example.com
```

A newly opened terminal needs the same command. Claude Code and `docker compose` read this variable too, so neither should be run in that terminal.